A supervising professor who needs to set up a law school clinic once, recording practice areas, jurisdiction and supervision style and uploading the handbook and rules, does so through a single interview in the legal-clinic plugin. That plugin is part of Anthropic's claude-for-legal repository on GitHub, and the interview is its cold-start-interview skill. Typing `/legal-clinic:cold-start-interview` invokes it, and either `--redo` or `--check-integrations` can be added as an argument.